**Three details of `"clear_at": "next_user_message"`**

`"clear_at": "next_user_message"` marks a `role: "system"` message as turn-scoped on the Claude API (beta `mid-conversation-system-clear-at-2026-08-21`). Three details apply. Its content is `text` only. It accepts no `cache_control` marker, so the cache breakpoint belongs on the user turn before it. And it is cleared by the next user message, even one made up solely of `tool_result` blocks.

```json
{"role": "system", "clear_at": "next_user_message", "content": "Answer in one paragraph."}
```